**I've just started with the Anthropic Terraform provider and inherited an OpenTelemetry destination from a teammate. How do I find out what actually goes into the spans it gets?**

Read `traces.content_mode` on the `anthropic_beta_telemetry_destination` data source. This String attribute states what the exported spans contain, and it has two available values: `"metadata_only"` and `"content"`. It belongs to the read-only `traces` block, so the data source reports the setting and does not change it. To look the destination up, you supply its ID, which has the form `tdst_...`, in the required `destination_id` argument.

```hcl
data "anthropic_beta_telemetry_destination" "inherited" {
  destination_id = "tdst_..."
}

output "span_contents" {
  value = data.anthropic_beta_telemetry_destination.inherited.traces.content_mode
}
```